Checking your setup is the third and last part of setting up Enterprise Frontier Safeguards (EFS), a beta offering, on Claude Platform on AWS. You send test requests containing no sensitive data to the workspace, then look in the bucket you chose under **Sealed Safety Data storage**. That setting controls where Anthropic sends Sealed Safety Data: prompts, responses and model reasoning, encrypted in Anthropic's format. New objects show up under `slab/` or `safeguards-data/slab/` once the bucket selection takes effect.